A 400 error from Claude Sonnet 4.6, Claude Haiku 4.5, Claude Opus 4.5 or Claude Opus 4.6 on the `bedrock-runtime` endpoint of Amazon Bedrock can come from the beta header `thinking-display-titles-2026-12-01`. On this endpoint, models from Claude 4.6 and earlier might refuse it. The header belongs to thinking titles, a Messages API feature that streams lines about Claude's current work during reasoning and has beta status for those four models. The fix after such a rejection is to drop the header and set `thinking.display` to something other than `"titles"`.